A trailing thinking block, meaning a block of Claude's reasoning that forms the very end of a request, makes the Claude API return a 400 error. What follows the block matters for truncated reasoning as well. When `max_tokens` cut a thinking block off before it finished, the API accepts that block in the history provided a `user` message comes after it.